On Friday morning, Anil has four unrelated chores for his open-source project: update a changelog, fix a broken link checker, tidy a config file and triage a crash report. He would normally sit through each conversation with Claude Code in turn, waiting in case a question came up.

Agent view, a research preview in Claude Code, suits independent tasks like these. He opens it with:

```bash
claude agents
```

From that screen he can do three things. He dispatches sessions, which then run in the background. He watches their state. When one needs him, he attaches to it and responds. A session dispatched this way moves into its own worktree, a separate git checkout, before it edits files, and agent view sessions report their results only to him. Four sessions at once multiply his token usage.